# The life of one credential in Claude Managed Agents onboarding

Suppose a developer wants an agent that reads pull requests on GitHub, and builds it through the `/claude-api managed-agents-onboard` flow for Claude Managed Agents. The flow has four beats: describe, agent, environment, session. The Console quickstart follows that same arc, and both work on the principle of "value before credentials", which means that an idea becomes a runnable session design before any authentication is requested. Here is what happens to the GitHub credential along the way.

**Describe.** The developer explains the job and mentions GitHub. No secret is requested.

**Agent.** The drafted agent config, which defines tools, skills, model and system prompt, now involves GitHub. At this point the design has made a credential relevant, so the flow flags it: the developer is told that it will be needed later. Nothing is collected yet.

**Environment.** The sandbox is defined in the environment config. The credential is still only a flagged item.

**Session.** A session is a single run of the agent. Anthropic provisions a sandboxed container for each session, and the agent's tools execute in it, unless the environment is `self_hosted`, in which case they execute on the developer's own worker. During setup for this run, the credential is collected, once. It binds through `sessions.create()`, and a smoke test then exercises it.

The timing follows from the API. Since `sessions.create()` is the call where credentials bind, session setup is the step that needs them, and the design of the agent config does not.